**Q: I was planning a middleware API for the Anthropic SDK for Ruby with one hook before the request and another after the response. That's a normal design, so it should pass review, shouldn't it?**

It wouldn't. REVIEW.md, the code review instructions in anthropics/anthropic-sdk-ruby, defines a middleware as an object with `#call(req, nxt)`. Under the heading "This repository's own rules", it tells reviewers to report as Important a middleware built from separate request and response hooks, and the same goes for a middleware API offered to users that is built that way.

Your two-hook plan matches what the rule describes. A middleware in this repository is an object with this method:

```ruby
def call(req, nxt)
  # ...
end
```